**OpenTelemetry export: coverage and setup**

OpenTelemetry export launched in beta on October 14, 2026. It traces two kinds of activity in your own observability platform: Messages API requests and Claude Managed Agents sessions. The Claude SDK emits spans in seven languages, which are Python, TypeScript, C#, Go, Java, PHP, and Ruby. The API can send spans too, but only after you add an OpenTelemetry destination in the Claude Console.